After a long session, Devin's agent has studied his billing service and proposed a queue-based redesign. He is curious about a simpler cron-based design too, but he's afraid that asking about it will derail the conversation he has invested in.

Forking a session in the Claude Agent SDK is made for this. A fork is a new session whose history begins as a copy of the original's, so the agent brings along everything it already learned. The original session is left unchanged, and Devin can go back to it if the cron idea fails. Fork is an option field on `query()`, set through `ClaudeAgentOptions` in Python or `Options` in TypeScript, and it needs the original's session ID from the result message's `session_id` field. Sessions hold the conversation only, so reverting file edits calls for file checkpointing.